**Key paths inside an unpacked .docx file**

`word/document.xml`, `word/comments.xml` and `word/media/` are the three paths that the docx skill in Anthropic's claude-agent-sdk-demos repository lists as key file structures of an unpacked Word document. The first, `word/document.xml`, contains the main document contents. The second, `word/comments.xml`, holds the comments that document.xml references. The folder `word/media/` stores embedded images and other media files.